**Google Cloud access that Anthropic manages**

The platform lead at a fitness coaching startup tells a developer that their Google Cloud access to Claude is the Anthropic-run variety and sends along a workspace ID. The developer's TypeScript workout planner needs the right client and a place to put that ID.

This offering is Claude Models on Google Cloud (Anthropic managed). The Anthropic TypeScript SDK supports it through the `AnthropicGoogleCloud` client, which is in beta. It is installed with:

```bash
npm install @anthropic-ai/google-cloud-sdk
```

To supply the workspace ID, he passes `workspaceId` to the `AnthropicGoogleCloud` constructor. The alternative is to set the `ANTHROPIC_GOOGLE_CLOUD_WORKSPACE_ID` environment variable.

He should not confuse this with Claude Models on Google Cloud (Google managed). That offering is served by `AnthropicVertex` from `@anthropic-ai/vertex-sdk`, so it is the wrong match for the planner's Anthropic managed access.